**Adapting the tag grouping to a different key**

An eligible Claude Enterprise organization labels its work with a tag key called `department` and wants cost across projects, chats, and Claude Code and Cowork sessions. In this beta feature of the Usage and Cost Analytics API, the only edit needed to the usual `cost_code` grouping is the text between the brackets. The middle segment, `claude_apps`, is fixed. The resulting `group_by` value is `tags.claude_apps[department]`, following the pattern `tags.claude_apps[<your tag key>]`.